**Product profile: add-in conversations as Compliance API local sessions**

Conversations in Claude for Microsoft 365 and in the Claude add-ins for Google Docs, Google Sheets, and Google Slides reach Claude Enterprise organizations through the local session endpoints under `/v1/compliance/apps/sessions/local`. Coverage of some products on the session endpoints is in beta.

**Identification.** The `product_surface` field carries the prefix `office_agents/` and then an app name.

| Family | Suffixes |
| --- | --- |
| Claude for Microsoft 365 | `excel`, `powerpoint`, `word`, `outlook` |
| Google add-ins | `google_docs`, `google_sheets`, `google_slides` |

With no suffix, `office_agents` says only that the app went unrecorded. Nothing else in the response names it, so attributing the session to Microsoft 365 would be a guess. Recording of the Google values started on October 5, 2026. A Google Slides session last used on or before that date can show the bare value, and it becomes `office_agents/google_slides` if the user returns to work in it.

**Deletion.** Removing a conversation inside the add-in affects the client only. The session object has no `deleted_at`, and the session stays in the list until retention takes it out.

**Lifetime.** Retention is therefore what ends visibility, and it follows the organization that ran the session. Content is stored for 6 years from capture unless the organization has a finite custom conversation retention period, which then governs whether it is longer or shorter. The period must be set for chats or for all data, on the Data and privacy page under **Organization settings** in claude.ai. A period for projects or artifacts is ignored for these sessions. Where HIPAA readiness is enabled, storage lasts 30 days from capture, or the custom period if that is shorter, and the 6-year default does not apply.